Before lunch, Priyanka closed her terminal in the middle of a long discussion with Claude Code about her TypeScript invoicing tool. Back at her desk, she starts retyping a summary of what they had covered.

She doesn't need to. The `-c` flag continues the most recent Claude Code conversation in the current directory, so she changes into the project folder and runs:

```bash
claude -c
```

The directory matters, because `-c` looks for the latest conversation in the directory where she runs it.

For a single follow-up request, she can combine `-c` with `-p`, the flag that sends a query via the SDK. This continues the same conversation via the SDK:

```bash
claude -c -p "Check for type errors"
```